**Why a forgotten note can still be stored**

A note that Claude no longer reads, and that no longer appears in the memory files view, can still exist in an older version of the memory. Claude Tag keeps those earlier versions with the workspace or channel scope, and they go only when that scope's data is deleted. This is the outcome whether someone in a Slack channel tells Claude to forget an entry or an Owner deletes it from the scope's memory files. Neither action interrupts Claude's replies.